**I plan fifth-grade math lessons against my state's standards. Can Claude see those standards, or do I have to paste them in myself?**

If you use Claude for Teachers, the free offering for verified US K-12 educators, Claude can get them through the Learning Commons connector, which is included. That connector supplies Claude with academic standards for all 50 US states, so your state is covered.

Learning Commons provides two more things beyond the standards themselves: the prerequisite skills that sit beneath each standard, and curriculum context.